`anthropic-workspace-id` is a Claude API request header that carries a workspace ID. With the Anthropic Ruby SDK, set this header when your API key is a personal key or a service account key that is scoped to the organization. The header's value is the ID of the workspace you are selecting.